`getAllListeners()` and `getListener(id)` are the two lookup methods on `ListenersManager`, the class that manages event-driven listener scripts in the TypeScript email-agent demo of Anthropic's claude-agent-sdk-demos repository. The first returns the `ListenerConfig` of every loaded listener. The second returns the `ListenerModule` (config plus handler) for one ID, or `undefined` when nothing with that ID is loaded.

```typescript
getAllListeners(): ListenerConfig[] {
  return Array.from(this.listeners.values()).map(l => l.config);
}

getListener(id: string): ListenerModule | undefined {
  return this.listeners.get(id);
}
```